Three mapping labels for patent claim charts are limited to one kind of chart. An invalidity chart, which compares claim elements with prior art, is the only place for `anticipation` and `obviousness-combination`. An infringement chart, which compares them with an accused product, is the only place for `doe`, the label for equivalence by function-way-result or insubstantial differences. The `/claim-chart` skill in Anthropic's litigation-legal plugin sets these limits in its mapping table.